A defined outcome on a Claude Managed Agents (beta) session is not evaluated while a workflow run is open. A workflow run is the execution of a program that the agent wrote to run many agents, and it stays open until it ends. The hold on starting an evaluation applies equally to a run that is running and to one that is idle. After the run ends, the agent reads its result in a turn, and that turn can start an evaluation.